**Q: I'm new to running pilots, and my manager wants to know how we'll tell whether our AI agent worked. What kind of targets should I write down?**

Write down targets that you can measure and can realistically reach. Anthropic's financial services guide to building autonomous AI agents tells teams to define clear success metrics during Phase 1 of its roadmap, the pilot phase, and to make success "measurable and achievable." It offers three examples: 85% accuracy on defined tasks, 50% time savings and positive user feedback. The guide introduces these with "for instance," so they illustrate what a clear metric looks like rather than set thresholds that every pilot must meet.